**Matching an administrative task to the right memory call**

Work on Claude Managed Agents memory stores (beta) often falls into two groups. Tasks about history include browsing past changes, reading one old snapshot and scrubbing a snapshot's content, and these are the `list`, `retrieve` and `redact` calls on `memory_versions`. Tasks about the container include making a store, fetching it, changing it, enumerating a workspace's stores, freezing one and removing one. Those correspond to `create`, `retrieve`, `update`, `list`, `archive` and `delete` on the memory store resource.